**`attachment`, `geo` and `display_name` on an external key**

The `attachment` field in the example response of the Claude API's beta Get External Key endpoint is an object with its own `type` field, shown as `"attached"`. Next to it, `geo` has the value `"us"` and `display_name` has the value `"prod-us-key"`. They are part of the returned `BetaExternalKey`, an organization-scoped CMEK config that workspaces attach to.

```json
{
  "attachment": {
    "type": "attached"
  },
  "display_name": "prod-us-key",
  "geo": "us"
}
```